Twenty turns into a session, an operator decides that a Claude API support agent should start answering more briefly. Editing the system prompt to say so would invalidate the prompt cache. The harness leaves that prompt alone and picks one of two mechanisms according to the model. Where the model supports it, the harness appends a `{"role": "system", ...}` entry to `messages[]`, known as a mid-conversation system message, which requires no beta header. Where the model does not, the fallback is a `<system-reminder>` text block in the user turn.